Three business owners meet at a conference and find they share a question: how to get in front of teams that use Claude. One makes a scheduling app, one sells an AI agent built on Claude, and one runs a consultancy.

The Claude Marketplace invites companies in through three routes, under the heading "Bring it to the Claude Marketplace." A company can publish a plugin, which connects apps, data and tools to Claude and suits the app maker. It can list an agent or product, the route for the agent vendor. Or it can join the partner network, whose consulting partners and system integrators help organizations implement Claude, which suits the consultancy. The three routes mirror the add, buy and scale parts of claude.com/marketplace.